Priya maintains a small add-on that notes every tool Claude uses, and a teammate's add-on refuses certain commands outright. She wants to know whether her log will miss those refused calls.

In Claude Code, both add-ons are mods, and their hooks (event handlers) on the same event form one middleware chain. A mod's `next` calls the following mod's hook, and the final `next` reaches Claude Code's own behavior. The first mod is the outermost: it sees the event before the others, sees the result after them, and decides whether the others run at all.

Priya's answer therefore depends on position. If her mod comes earlier, it logs every call, since a later mod can't stop an earlier one from seeing an event. If her teammate's mod comes earlier and answers without calling `next`, her hook never runs for that call.